**Q: Two IDs go in the Claude Tag domain lookup URL. Which is which? I have a `capp_` one and an `apr_` one.**

The `capp_` value identifies the Bundle and goes in `bundle_id`. The `apr_` value identifies the Bundle Domain, which is one of the Bundle's network rules, and goes in `domain_id`. Both path parameters of the Claude API's beta Get Bundle Domain endpoint are strings, and the Bundle comes first in the path:

```
GET /v1/organizations/claude_tag/bundles/capp_011CZkZjLP1cWxj5EtMmdgbq/domains/apr_01SvpyRQK3nN6eH9uhRA7n1q
```

The prefixes give you a quick check: `capp_` follows `/bundles/`, and `apr_` follows `/domains/`.